A contractor reviewing an export query sees that the dates and the file format were declared as plain text, since their values look like text, and wonders whether that matters. For TRES Finance exports it does. The `tres-report-create` skill in the TRES Finance plugin for Claude Code says a wrong GraphQL variable type returns HTTP 400 and creates no report.

The exact types are `String` for `exportFormat`, `exportName` and `currency`; `ReportOutputFormat`, not `String`, for `outputFormat`; `DateTime`, not `String`, for `timestamp_Gte` and `timestamp_Lte`; and `[String]`, not `[ID]`, for `identifier_In`, `children_Asset_AssetClass_In` and `children_BelongsTo_In`. The declaration line of the skill's verified Transaction Ledger query shows most of them:

```graphql
query($limit: Int, $offset: Int, $timestamp_Gte: DateTime, $timestamp_Lte: DateTime,
      $exportFormat: String, $exportName: String, $currency: String, $outputFormat: ReportOutputFormat)
```